**Q: Adding Amplitude in Claude Tag. Dialog shows two auth choices. What are they?**

Selecting **Amplitude** in the **Add a connector** dialog of Claude Tag brings up two routes under **How Claude authenticates**:

- **Paste an API key**, which is already selected when the dialog opens. This route uses an Amplitude project's API key together with a secret key.
- **Sign in to Amplitude as Claude**, which connects by signing in as an Amplitude user.

Pick the one you want and click **Continue to Amplitude**. That button opens the connect form for whichever route is selected, so if you want the sign-in route, switch away from the default first. With either choice, Claude can use the connector in every channel where it is on.